**Do I have to learn a different wiring approach for each feature in the Zoom Meeting SDK for Windows?**

According to the `zoom-meeting-sdk-windows` skill in the partner-built Zoom plugin (Anthropic's knowledge-work-plugins repository), no: every feature follows one universal 3-step pattern. `[Feature]` below is a placeholder for the feature's name.

1. Get the controller, which is a singleton: `meetingService->Get[Feature]Controller()`
2. Implement an event listener: `class MyListener : public I[Feature]Event { ... }`
3. Register the listener with `controller->SetEvent(listener)`, then call the controller's methods.

The skill calls this its key architectural insight and links an SDK Architecture Pattern guide, `concepts/sdk-architecture-pattern.md`, for more detail.